The Claude API's own OpenTelemetry tracing, called API tracing, exposes work that the API performs on a request. It shows each model run within the request, the server tools that the API runs, and the MCP connector tools that the API runs. SDK tracing, the kind produced by the Anthropic SDK, does not include these items when it is the only tracing in place. They are available with API tracing alone or with both kinds enabled.